The invoice reader at a small accounting firm sends scanned text to the Claude API and decides what to do on failure with checks like `if "rate" in str(e)`. The list of phrases keeps growing, and nobody is sure that it covers every case.

Anthropic's SDKs are built so this text searching is unnecessary. Each HTTP status code maps to its own typed exception class, and the rule is to always catch those classes instead of matching strings in error messages. In the Python SDK, a 429 arrives as `anthropic.RateLimitError` and a 401 as `anthropic.AuthenticationError`:

```python
try:
    msg = client.messages.create(...)
except anthropic.AuthenticationError as e:  # 401
    ...
except anthropic.RateLimitError as e:       # 429
    ...
```

Class names differ between languages, so Java calls the 401 class `UnauthorizedException`. Go works differently: it returns a single `*anthropic.Error`, and code branches on its `StatusCode`.